**When the arriving Claude Desktop version differs in its last number**

An administrator expected v19.9903.0 on slower-channel devices and got v19.9903.1. A change confined to the final part of the version number marks a fix to the same Claude Desktop release. In that case the original and the fix came out on one Thursday, and Anthropic promoted the fixed build a week later, the following Thursday. Whenever the selected release has since been fixed, the corrected version is what goes to the `staggered` release channel.